Three things are needed, besides the general Claude Tag API prerequisites, to work with a Claude Tag Bundle's credentials in this Claude Enterprise-only beta. One is an attachment of the Bundle to each Slack channel or workspace where Claude should use them. Another is the Bundle's `capp_` ID. The last is an Enterprise Admin API key in `ANTHROPIC_API_KEY` with the right scopes: making changes takes `write:claude_tag`, and reading takes `read:claude_tag`.